**Q: I've used AI assistants on my own for a long time, so I'm curious how memory works once a whole group is involved. Does a multiplayer agent learn only from the person who set it up?**

Its memory comes from the whole group. According to Claude Academy's course Building Effective Human-Agent Teams, a multiplayer agent's memory grows over time from every person who works with it. A multiplayer agent is one that operates as itself, and shared memory is one of its three key capabilities, alongside its own identity and credentials and shared context. The solo assistants you're used to fit the course's single-player description when they act as an extension of you and know what you know.